**Updating a Managed Agents memory store: PUT or PATCH?**

Neither. Claude Managed Agents updates a memory store with `POST`. A memory store is persistent, workspace-scoped memory that lasts across sessions, and three operations share the path of a single store:

```
GET    /v1/memory_stores/{memory_store_id}   GetMemoryStore
POST   /v1/memory_stores/{memory_store_id}   UpdateMemoryStore
DELETE /v1/memory_stores/{memory_store_id}   DeleteMemoryStore
```

`GET` returns the store's details, `POST` updates the store, and `DELETE` removes it. Watch the path on `POST` requests: with a store ID it is an update, while `POST /v1/memory_stores` with no ID creates a new store. All of these are beta endpoints and use the `anthropic-beta: agent-memory-2026-07-22` header.